Two services at an e-scooter company, one in Go and one in Java, let Claude look up long parts diagrams described in text. Both authors have searched for a way to mark the wrapper around the tool's output as cacheable, and neither found one.

It isn't there. The Claude SDK tool runner (beta) wraps a tool's output in a `tool_result` block, and neither the Go nor the Java runner can currently set `cache_control`, the prompt caching marker, on that outer block. Both offer the same workaround: the tool's own function puts the marker on the inner text block it returns.

Go, inside the handler:

```go
return anthropic.BetaToolResultBlockParamContentUnion{
	OfText: &anthropic.BetaTextBlockParam{
		Text:         partsText,
		CacheControl: anthropic.NewBetaCacheControlEphemeralParam(),
	},
}, nil
```

Java, inside the tool's lambda:

```java
return BetaToolResultBlockParam.Content.ofBlocks(List.of(
    BetaToolResultBlockParam.Content.Block.ofText(
        BetaTextBlockParam.builder()
            .text(partsText)
            .cacheControl(BetaCacheControlEphemeral.builder().build())
            .build())));
```

Here `partsText` is the string the tool looked up.